**Activate gave me a 400 with `storage_verification_failed`. Now what?**

One or more of Anthropic's checks on your bucket setup failed. This error comes from the Admin API request that activates an External Storage, the record of your bucket for customer-owned storage in Enterprise Frontier Safeguards (beta). The code appears in `error.details.error_code`, and the specifics are in `error.details.failed_checks`.

Read each `message` in that list and do what it says. If the fix has you run the Terraform apply for your Google Cloud Storage bucket again, wait 10 minutes afterward. Then send the activate request again. One case differs: when a `message` tells you to create new External Storage, send the activate request for the new record instead of the old one.